**Q: All our support agents carry a claim in common, so matching on that would save us a long list. Acceptable for grants from self-hosted Claude Managed Agents?**

No. A claim that agents share doesn't single out one agent, so your authorization server must not go by it. In a workload authorization grant, the JWT that the self-hosted deployment signs to obtain an access token, the agent is named by two claims taken together: `iss` and `agent_id`. Accept the grant only if that pair matches an agent that the deployment's operator listed for you.

The `sub` claim isn't a substitute either, because it can change.